**Q: Running `claude -p`, telemetry export seems broken, no errors printed. How do I see them without `--debug`?**

Set `CLAUDE_CODE_OTEL_DIAG_STDERR` to `1` before you launch Claude Code:

```bash
export CLAUDE_CODE_OTEL_DIAG_STDERR=1
claude -p "summarize this repository"
```

By default, Claude Code shows OpenTelemetry exporter diagnostic errors only when you run with `--debug`, so a failing exporter stays quiet in a normal run. With this environment variable set, those errors are written to stderr in a `-p` (non-interactive) session or an Agent SDK session. A Prometheus port collision is one example of an error that it surfaces. The variable requires Claude Code v2.1.179 or later, so update first if you are on an older version.